**Q: Do I have to build contract review workflows in Claude from scratch, or does something prebuilt exist for in-house counsel?**

Something prebuilt exists: the Legal plugin. It is aimed at in-house legal teams and speeds up contract review, NDA triage, and compliance workflows. NDA triage and contract review come already written as skills, where a skill teaches Claude to do one task your team's way. After you add the plugin, you can use its skills in any chat by typing `/` and the skill's name, for example:

```
/triage-nda
/review-contract
```

If the built-in steps don't match how your team works, you can customize the plugin so its skills follow your process.